**Making Ctrl-D and Ctrl-C work at a Node chat prompt**

Two keystrokes need extra wiring in the TypeScript MCP (Model Context Protocol) tutorial client, docs version 2026-07-28. Ctrl-D ends stdin, yet a pending `readline` prompt is not rejected by that alone. Ctrl-C is intercepted by `readline` in a terminal, so the client has to exit on its own.

```typescript
const onClose = () => ac.abort();
rl.on("close", onClose);
rl.on("SIGINT", () => process.exit(130));
```

The `SIGINT` listener settles Ctrl-C by exiting immediately. For Ctrl-D, `ac` is an `AbortController`, and passing `{ signal: ac.signal }` releases the waiting `rl.question()`.